`estimate` is one of three basis labels, alongside `analysis` and `judgment`, that the trade-study-report skill in Anthropic's Claude for Manufacturing plugin attaches to scores. It marks a value computed from model values by a stated formula, for example stiffness scaled as t³ from `wall_thickness`. The skill holds that an estimate "is neither analysis nor opinion." Claude is told to label it `estimate`, print the formula and inputs beside it, and never let it be read as either of the other two.